SEP-2164, the Model Context Protocol (MCP) proposal created on 2026-01-28, includes a sample response for a resource that does not exist. It is a JSON-RPC 2.0 error whose `code` is `-32602` (Invalid Params), whose `message` reads "Resource not found", and whose `data` names the missing `uri`:

```json
{
  "jsonrpc": "2.0",
  "id": 2,
  "error": {
    "code": -32602,
    "message": "Resource not found",
    "data": {
      "uri": "file:///nonexistent.txt"
    }
  }
}
```

The proposal is Final and kept as a historical record; the current MCP specification is authoritative.